A municipal library runs its reading-recommendation tool on an older model, Claude Sonnet 4.6. Patrons have started typing requests in Arabic and Vietnamese, and the one developer on staff assumes she must upgrade to a newer model, or find a special international edition, before the tool can answer them.

No migration is needed for that reason. Multilingual support, meaning Claude's ability to read and write languages other than English, is available on every Claude model. That covers `claude-sonnet-4-6` as well as newer IDs such as `claude-sonnet-5-6`, `claude-opus-5-6` and `claude-haiku-5-5`.

Availability on all models does not mean identical quality in all languages. Performance varies by language and is particularly strong in widely spoken ones, so she should test both Arabic and Vietnamese with real patron requests. She should also pass those requests to Claude in their native script rather than transliterated into Latin letters.